**Q: Total beginner here! My first scheduled deployment on Claude Managed Agents fires at 3 a.m., and I'd love to see it work before bedtime. Do I have to change the cron schedule to a few minutes from now?**

Leave the schedule alone. RunDeployment triggers the deployment immediately:

```
POST /v1/deployments/{deployment_id}/run
x-api-key: <key>
anthropic-version: 2026-10-21
anthropic-beta: managed-agents-2026-04-01
```

Put your deployment's `depl_` ID in the path. A run started this way has `trigger_context.type: "manual"`, which marks it as triggered by hand and not by the clock. The call is accepted even when the deployment is paused. Managed Agents is in beta, hence the `anthropic-beta` header; the Python and TypeScript method `client.beta.deployments.run` adds that header automatically.